Before debating upside or downside, a sector analyst wants a middle-of-the-road valuation and asks where its growth numbers should come from. In Anthropic's dcf-model skill, part of the financial-services GitHub repository, that is the Base case, the middle of three scenarios (Bear, Base, Bull) in the discounted cash flow (DCF) model.

The Base case takes revenue growth from consensus or management guidance. Margins expand moderately, based on operating leverage. The WACC (weighted average cost of capital) is the current market-implied figure. Terminal growth is aligned with GDP, at 2.5-3.0%, and CapEx (capital expenditure) assumptions are standard. The analyst selects this case by entering 2 in the model's case selector cell. The base case is also the cell that gets bolded in each sensitivity table.